If four attempts fail with errors and two are cut off during an eval hillclimb on a Claude app, a custom results page has to report them without letting them move the averages. The page, built in addition to `report.html`, shows those attempts as counts next to the mean scores and never folds them into the calculation. This treatment covers both kinds of failure: errored attempts and truncated attempts.